**I'm building a UI on top of the commerce-agents reference shopping agent. When a safety check stops a tool call, say a cart add with an id the session never saw, how does my host find out?**

The call comes back as a normal tool result that names the gate that stopped it. A gate is one of the checks the reference agents apply before a write, such as the provenance check on cart ids. The held result is built with `ToolOutcome.held` in `commerce_common/streaming.py`. On the host side, the `tool_result` event for that call carries `status: blocked`, so your UI can look for that value to tell a held call from one that ran. The same behavior applies to the merchant agent's gates.